Claude Cowork, the desktop application where Claude works across local files and connected apps, and the Microsoft 365 add-ins are the two places where Anthropic says each legal role in its Claude for the legal industry guide can run as a plugin. These roles, such as Commercial Legal or Litigation Legal, run there for desktop use with a human in the loop. Lawyers stay in the workflow, reviewing and approving the agent's outputs before anything moves downstream.